Yuki, a freelance app developer, is deciding between a short top-level guide for Claude and a fuller one, and wants to know exactly what the longer version adds.

The claude-md-improver skill, in Anthropic's claude-md-management plugin, offers two project-root templates for CLAUDE.md, the file that holds project memory for Claude. Project Root (Minimal) has the project name, a one-line description, and three sections, Commands, Architecture and Gotchas:

````markdown
# <Project Name>

<One-line description>

## Commands

| Command | Description |
|---|---|
| `<command>` | <description> |

## Architecture

```
<structure>
```

## Gotchas

- <gotcha>
````

Project Root (Comprehensive) keeps all of that and adds four more sections, placed between Architecture and Gotchas: Key Files, Code Style, Environment and Testing. The templates reference advises using only the sections relevant to the project, so Yuki checks whether she has real content for those four before picking the longer form.